A page-generating script is no shield for the held-out set, the test split of an eval hillclimb on a Claude app. A hillclimb improves the app round by round, and the session proposing changes must not see test-split content. That same session opens the extra results page, the static HTML page built beyond `report.html`, to check it, and at that moment it reads whatever the script embedded. Test-split content therefore has to stay out of the embed altogether.